**A control in our Compliance API security posture results has status `review`. I assume that means its attestation is up for renewal?**

That assumption mixes up two unrelated values. The attestation state `review_due` means an attestation's end date has come. The status `review` appears on an automatic control whose current value is looser than the recommended value, and it is rated `failed`.

One other status also carries the `failed` rating, namely `failed` itself. It can appear on automatic or manual controls, and it has two causes: the current value does not meet the recommended value, or an attestation that the response leaves out produces that result. To find every failing control, select on `rating` equal to `failed`, which covers both `review` and `failed`.